**Two outcomes of a continuation response**

A continuation response is what comes back after a client supplies a tool result to paused code in programmatic tool calling on the Claude API, a feature built on code execution tool version `code_execution_20260120` or later. The code picks up at the point where it stopped and processes the result. The response then reflects one of two outcomes:

- Another pause, with further programmatic `tool_use` blocks for the client to answer.
- Completion of the code execution, which lets Claude continue the turn.

`stop_reason` and each `tool_use` block's `caller` show which one occurred.